Someone deciding what to review before a last check of their learning on Claude Academy can focus on a short list: the 4D Framework and its loops, their use in research, business data and everyday workflows, and the guidance on AI use policies. These are the topics that come back in the 7 questions of the final quiz for AI Fluency for Small Businesses, where 80% or higher passes.